**Which invite operations does Anthropic's beta organization API offer?**

There are four, and all of them sit under the path `/v1/organizations/invites`. Create Invite asks a user to join the organization by email. List Invites returns the organization's invites. Get Invite fetches a single invite by its ID, and Delete Invite removes an invite that is still pending.

```
POST   /v1/organizations/invites
GET    /v1/organizations/invites
GET    /v1/organizations/invites/{invite_id}
DELETE /v1/organizations/invites/{invite_id}
```

Create and List use the base path as it is. Get and Delete add the invite's ID as a final path segment, written `{invite_id}`.